**Q: Which Anthropic TypeScript SDK versions do I need for the `code_execution_20260120` tool and the 20260318 web fetch tool? I figured the dates in the names told me.**

The dates in the tool names do not match the SDK release dates, since both tools reached the Anthropic TypeScript SDK in June 2026. Version 0.105.0 (2026-06-18) added support for `code_execution_20260120`, and version 0.107.0 (2026-06-29) added support for the 20260318 web fetch tool. Running 0.107.0 or later covers both.

Version 0.105.0 also changed stream handling: it began parsing partial tool JSON input lazily.